**One change per eval run when quality is at stake**

Lowering effort and tightening a budget in the same test run leaves no way to tell which change moved the pass rate. Claude API cost levers that exchange capability for savings are therefore applied singly, each measured on the project's eval before the next is tried. These levers are called tradeoffs. Effort and budgets are the first of them, and every lever after those two belongs to the same category.